# Worked example: building a statistics unit with skills from "AI Fluency for educators"

Priya teaches introductory statistics and has taken the Claude Academy course "AI Fluency for educators". She uses four of its skills to prepare a unit on sampling, working in Claude.ai.

**Her teaching context document comes first.** The course teaches participants to build this reusable document, which captures three things: pedagogical values, constraints, and a student profile. Priya writes that she values learning by doing, that she has three class sessions for the unit, and that most of her students are anxious about math.

**Next she plans the unit.** She applies the 4Ds of the AI Fluency Framework (Delegation, Description, Discernment, Diligence) to three planning jobs that the course covers. She identifies the essential content, maps the learning journey across her sessions, and articulates measurable learning objectives, such as "identify the sampling method used in a given study".

**Then she produces materials.** Lecture slides, study guides, in-class exercises, and assessments are the materials that the course teaches participants to create through AI collaboration, grounded in the context they have established. Priya supplies her context document and asks for one of each.

**Finally she evaluates and refines.** The draft exercise relies on notation that her students have not met. The course's method for this stage is the Description-Discernment loop, which is used to evaluate and refine AI-generated materials against students' needs. Priya checks the draft against her student profile, explains the problem, and reviews the revision.

Because the context document is reusable, she starts her next unit from the same one.